`mcpFileMentionsEnabled` lets users of Claude Desktop on 3P (20.12914.0 or later) type @ to pick a file from Google Drive or Box, but two other settings can leave the list empty. No file appears while `mcpPersistentAlwaysAllowEnabled` is `false`. The same happens where the `toolPolicy` on the Google Drive or Box entry in `managedMcpServers` sets that server's search tool to `ask` or `blocked`.